Ten scheduled runs under a `"2000"` cap could together cost about $200 USD, since each one may spend up to roughly $20 (the amount is counted in cents). That arithmetic surprises developers who expect a cumulative ceiling. In Claude Managed Agents (beta), a scheduled deployment hands every session it launches its own copy of the cap, so each run is bounded separately. The setting behind this is the optional `budget` object, shaped like a session budget and accepted both when the deployment is created and when it is updated.